**`mcp.NewBetaTool` needs a `session`. Where does one come from?**

*I assumed `anthropic.NewClient()` would hand it to me.*

It comes from a separate library. In Anthropic's Go SDK, the Model Context Protocol (MCP) client and session are created with `github.com/modelcontextprotocol/go-sdk/mcp`, imported under the alias `mcpsdk`. `NewClient` builds the MCP client, and calling `Connect` on that client returns the session:

```go
import mcpsdk "github.com/modelcontextprotocol/go-sdk/mcp"

mcpClient := mcpsdk.NewClient(&mcpsdk.Implementation{Name: "my-app", Version: "1.0.0"}, nil)
session, err := mcpClient.Connect(ctx, &mcpsdk.CommandTransport{Command: exec.Command("mcp-server")}, nil)
if err != nil { log.Fatal(err) }
defer session.Close()
```

You then pass that session to `mcp.NewBetaTool(mcpTool, session)`, from Anthropic's own `mcp` package, to produce tools for the beta tool runner. Leave the session open until the runner is done.